Claude Code is Anthropic's agentic coding tool. It runs in a developer's terminal, and it works directly on the repository (repo) that the developer has in front of them. Anthropic gives this description on the page for its webinar "Claude Code for State and Local Governments," where this way of running the tool is called "terminal-based, repo-local deployment."